**I'm writing error handling for the Claude platform's beta Environments API. Do all the errors share one generic `details` type?**

They don't. Each error carries a `details` object of its own type, and that object repeats the `error_code` of the error it belongs to. The six pairings are:

```
BetaEnvironmentArchivedErrorDetails        error_code: "environment_archived"
BetaInvalidConfigTypeChangeErrorDetails    error_code: "invalid_config_type_change"
BetaInvalidMetadataErrorDetails            error_code: "invalid_metadata"
BetaEnvironmentCreateDisabledErrorDetails  error_code: "environment_create_disabled"
BetaEnvironmentUpdateDisabledErrorDetails  error_code: "environment_update_disabled"
BetaEnvironmentNotFoundErrorDetails        error_code: "environment_not_found"
```

An archived-environment error therefore shows `environment_archived` twice: once as the error's own `error_code` and again inside its `BetaEnvironmentArchivedErrorDetails`. The same pattern holds for `invalid_metadata` and the other four codes.